There is exactly one chance to give a Claude Managed Agents session a hard spend ceiling, and it comes when the session is created. Later attempts on an uncapped session fail with a 400, and a session whose ceiling was removed cannot get one back. A developer who needs more room while keeping a limit changes the cap and leaves the ceiling in place. The ceiling is called a session budget and is passed in the optional `budget` field.